# How to turn on quick entry and send your first message (Claude Desktop, macOS)

Quick entry lets you open Claude from any app on a Mac running macOS 12 or later, as long as Claude Desktop is running. These steps take you from setup to a sent message.

**1. Respond to the setup prompt.** The first time you launch the updated version of Claude Desktop, a prompt offers to enable the quick entry shortcuts.

**2. Enable the chat shortcut.** In the quick entry prompt, tick the **Turn on shortcut** box and click "Continue."

**3. Test it.** Tap the Option key twice. A text box should open.

**4. Decide about voice.** The voice dictation shortcut is optional and starts out disabled, because turning it on takes over your Caps Lock key. To enable it, tick **Turn on shortcut** in the voice dictation prompt and click "Continue." Dictation needs macOS 14 or later.

**5. Send a message.** From any application, double-tap Option, which is the default shortcut. Type into the box, then press Enter or click the arrow icon. Your message starts a new chat with Claude.

**6. See recent chats.** Clicking "New chat" in the quick entry box brings up your five most recent conversations.

After this first run, both shortcuts are managed in **Settings > Desktop app**. In the older Settings layout, look in **Settings > System**, under **This computer**.